**Three page signs that an existing claude.ai tunnel is from research preview**

Open the page of an MCP tunnel you already have in claude.ai and check for three things: a **Beta** badge, the label **Beta token**, and the absence of a **Connect tokens** section. Any one of these is how a research preview tunnel presents itself. If you spot one, start with the Claude Enterprise guidance titled "Upgrading from research preview" before doing anything with a new tunnel stack release.